Building a Next.js site together with its content models in a single conversation is one of several jobs proposed for a connector in the Claude marketplace. Others start from existing material: a spec becomes scaffolded content models, a brief becomes a landing page, a schema yields TypeScript types, and spreadsheets are migrated into product catalogs. Auditing cross-locale content is also suggested. All of these uses come from the listing for the Agility CMS MCP server.